sentry-code-review is a skill included in the Sentry plugin for Claude Code, the debugging plugin listed in the Claude plugin marketplace on claude.com. According to that listing, the skill works on GitHub Pull Requests, where it automatically analyzes detected bugs and fixes them. It sits alongside the plugin's `/seer` and `/getIssues` commands.